**Checkpoints in a commercial-legal vendor review, from trigger to possible early stop**

The vendor-agreement-review skill in the commercial-legal plugin of anthropics/claude-for-legal gives Claude a series of checks, listed here in the order in which the skill presents them.

1. **Loading.** The skill is marked `user-invocable: false`. It comes into play when `/commercial-legal:review` detects a vendor MSA, a services agreement or something similar and loads it as reference.

2. **Matter context.** Claude checks `## Matter workspaces` in the practice-level CLAUDE.md. If `Enabled` is `✗`, the default for in-house users, practice-level context is used. If the setting is enabled and no matter is active, Claude asks: "Which matter is this for? Run `/commercial-legal:matter-workspace switch <slug>` or say `practice-level`."

3. **Destination.** Before producing output, Claude asks whether any channel, distribution list, counterparty or "everyone" that the user has named is inside the privilege circle, meaning the recipients who keep the memo protected. The skill says that public channels, company-wide lists, counterparty or opposing counsel, vendors, and clients (for work product) waive the protection.

4. **Practice profile.** If the profile is missing or still has placeholders, the user gets two choices: `/commercial-legal:cold-start-interview`, which the skill puts at 2 minutes, or "provisional", a review on generic defaults tagged `[PROVISIONAL — configure your profile for tailored output]`.

5. **Side.** Before applying the playbook, Claude decides whether the company is purchasing-side (the counterparty supplies goods or services) or sales-side (the counterparty is a customer). It asks the user about reseller agreements, partnerships and revenue shares when the answer isn't obvious.

6. **Deal-breaker.** If the team's one deal-breaker appears, Claude flags it at the top of the memo and halts the detailed review. The skill's example is a vendor's right to use customer data for training, which makes 30 minutes on liability caps pointless.